Before reaching out to, calling or pitching a particular individual, a seller may ask Claude "how should I approach them" or "who is this person". Answering means working out that one person's way of communicating, what drives them and a suitable approach. In the Humantic AI plugin from Humantic AI, Inc., the skill built for this job is `buyer-read`.